**So with binder-gauntlet, the write-up has to mention the checks I skipped and the designs I threw out, correct?**

Correct on both counts. One principle of the binder-gauntlet skill is "Not run ≠ passed": anything that was not checked is listed as not checked, with the reason. Another is "Reject in the open": candidates dropped on the evidence are part of the deliverable, again with the reason. To support this, the skill says to keep a running "set aside, and why" log from the first round of the design campaign. That log becomes topic 8 of the dossier, the validation write-up that the skill produces as its Part C.